**Attachment time sets the start of a tab's logs**

Requests that a tab made before your browser automation attached to it are invisible to Claude, and so are console messages from that earlier period. Anything the automation can't capture is left out as well, even after attachment. The reason is that the browser use tool is a client toolset on the Claude API: its `read_console` and `read_network` members, part of `browser_toolset_20260801`, depend entirely on your own automation for their data.